Protein data brought over from Seurat may already be altered, because `NormalizeData(normalization.method = "CLR")` transforms counts. For that reason the original assay, holding raw antibody-derived tag (ADT) counts, is the one to import. RNA counts are preserved too, in a layer named `"counts"`:

```python
adata.layers["counts"] = adata.X.copy()
```

The `citeseq_totalvi.md` reference in the scvi-tools skill of Anthropic's Bio-Research plugin gives this warning because CLR-normalized protein values are the wrong input for its CITE-seq model, totalVI.